**Can I paste whatever subject the rejected Idira token carried into my Claude federation rule and move on? The Console lists `match_subject_prefix`.**

Only after you recognize the value. In Workload Identity Federation, the rule's `subject_prefix` has to match the `sub` claim of the JWT-SVID, the short-lived token that Idira Secure Workload Access issues. That claim holds a SPIFFE ID.

Read `sub` first, either by decoding a token where the workload runs or on the Claude Console's **Authentication events** tab after a test call. If it is the SPIFFE ID of your workload, or of the spiffe-helper that writes its token file, update `subject_prefix` to match. Those two IDs can differ, so note which one you are seeing. When `sub` is neither of them, this fix doesn't apply.